**If I forget the repository wrapper in my worker's start command, the API call will fail and tell me, right? Self-hosted Claude Managed Agents server.**

It won't. The failure is silent. `cma-with-repositories` is the script that clones a session's repositories before the worker starts. A worker launched without it goes ahead and runs the session with no repository, and your client receives no error.

Because nothing alerts you, check the start command yourself. It should look like this:

```bash
cma-with-egress cma-with-repositories ant beta:worker run ...
```

The alternative is an image that runs the release archive's `kubernetes/sandbox/worker.sh`, which starts the worker in this form. The wrapper comes from `image-build/with-repositories.sh` in the archive and is installed as an executable at `/usr/local/bin/cma-with-repositories`.